Before pushing anything to 200 laptops, an administrator at a game studio wants to try Claude Code through the studio's LLM gateway (the relay between developers and the model provider) without altering her own setup for good. She was about to edit a settings file and revert it later.

Typing the variables directly in a terminal is the better route, rather than putting them in a `.env` or settings file. They last only for that terminal session, so closing it returns her machine to its normal configuration. She should use the same configuration that the rollout will deliver fleet-wide.

```bash
export ANTHROPIC_BASE_URL=https://llm-gateway.example.com
export ANTHROPIC_AUTH_TOKEN="<developer-key>"
```

In PowerShell:

```powershell
$env:ANTHROPIC_BASE_URL = "https://llm-gateway.example.com"
$env:ANTHROPIC_AUTH_TOKEN = "<developer-key>"
```

If her gateway reads the `x-api-key` header, she sets `ANTHROPIC_API_KEY` instead of `ANTHROPIC_AUTH_TOKEN`.